**`ANTHROPIC_BASE_URL` and `ANTHROPIC_API_KEY` for the `ant` CLI**

`ANTHROPIC_BASE_URL` and `ANTHROPIC_API_KEY` point the `ant` CLI at a self-hosted Claude Managed Agents server. Without them, `ant` calls the hosted service. For the Docker Compose stack, the key is the server API key from `.env`, not your Claude API key:

```bash
export ANTHROPIC_BASE_URL=http://127.0.0.1:8400
export ANTHROPIC_API_KEY=$(grep '^CMA_SERVER__API_KEY=' .env | cut -d= -f2)
```

If the shell doesn't keep variables between commands, set both again in each `ant` command.